Gate design in Stage 1 (Default Attack Surface Reduction) of the Claude Security plugin's attack-surface-analysis skill follows two rules. A gate is a change that puts code out of an attacker's reach. Where the bug is one of ordering, Claude fixes the ordering itself, checking whether the input type is enabled by configuration before any parsing or verification. Otherwise it uses the platform's smallest native always-on mechanisms: an existing option, a new option that defaults to off where the component has none, a build flag, or a server rule. Claude is told to resist custom frameworks.